**Troubleshooting Claude Tag threads that don't end well**

These entries cover Claude Tag, the product in which people tag Claude in Slack and each task runs in a thread with its own session.

**Symptom: you keep returning to a thread that never finishes.**
The task probably has no definition of done, meaning no stated end condition. Without one, Claude can't call the thread finished and you can't stop checking it. The cost falls on you: a thread takes one sentence to start, while closing it means reading the output, judging it and replying. State the end condition.

**Symptom: the task says "Done when CI is green," but Claude can't confirm it.**
Claude can close a thread on a condition only when it can observe that condition, and this one requires access to CI. If the channel isn't connected to the system that holds the proof, switch to a condition that you close yourself.

**Symptom: a pull request merged while review comments were still open.**
A request such as "Babysit this PR until it merges" can lead to a merge as soon as approvals arrive. List every part of the condition. When you mean approvals present, comments resolved and your final go-ahead, all three have to appear in the task.

**Symptom: a long-used thread has become hard to work in or review.**
A thread that collects many tasks eventually outgrows what one session can hold. Give each new task a new thread. The fresh session has full room for the work, reflects configuration changes made since the old thread began, and keeps that piece of work reviewable separately.